**Q: I've used the Claude Console for a good while, but I can't track down where the light and dark theme control lives. I keep looking for something called "theme" or "display." Which page is it on?**

Look for the label Appearance, which is the name the Claude Console gives its color mode setting. It sits on the general settings page, and the direct address is platform.claude.com/settings/general. Log in to your Console account first, then go to that URL. Under Appearance you will find the choices System, Light, and Dark.